**I added my own extra key inside one of the `userConfig` options in my Claude Code plugin, and now the whole plugin refuses to load. Extra keys were fine elsewhere in plugin.json. What gives?**

You've hit one of the manifest's strict objects. Four kinds of object accept only the keys Claude Code knows:

- `userConfig` options
- `channels` entries
- `lspServers` configs
- `monitors` entries

An unknown key in any of them counts as an error, and the plugin doesn't load. The tolerance you saw applies at the top level of `plugin.json`, where an unrecognized field is just stripped. Remove the extra key from the option, then run `claude plugin validate` on the plugin directory to confirm.